**Q: Aren't Claude Code self-hosted environments just Remote Control under a different name?**

No, they are different features. Remote Control lets developers continue sessions running on their own machines from a phone or browser. A Remote Control session ends when that machine stops running the session, and it is tied to the user who ran `claude`. Self-hosted environments, which Anthropic announced in public beta on August 6, 2026, run Claude Code sessions on shared infrastructure that the organization's platform team operates, and they can be used by any user. The two differ in where the session runs, who operates that infrastructure and who can use it.